After starting a session in the Claude Managed Agents beta, an application may want a list of that session's files. With the Anthropic SDK this takes two arguments. One identifies the session; the other supplies a required header, because the files namespace, unlike `client.beta.sessions`, leaves `managed-agents-2026-04-01` off. The arguments are `scope_id` and `betas`, passed to `client.beta.files.list`, shown here in TypeScript-style syntax:

```typescript
client.beta.files.list({ scope_id: session.id, betas: ["managed-agents-2026-04-01"] });
```